A developer on a recipe recommendation app already has a Claude API key, tied to the app's production workspace, that powers the product every day. She reuses it in a script meant to pull the team's Claude Code usage, and the script can't get the report.

The key's scope is the cause. Keys scoped to a single workspace, including workspace keys, don't work with the Claude Code Analytics API, which is the Admin API endpoint at `/v1/organizations/usage_report/claude_code`. Changing the date or page size in the request won't help.

She needs a different credential: a Console Admin API key, an access token with the `org:admin` scope, or a personal or service account key scoped to the organization. With an Admin API key, she sends `x-api-key: $ANTHROPIC_ADMIN_KEY` in the request, and the production workspace key stays with the recipe app.